Transforming an asset, generating an archive, downloading an asset backup and getting usage details in Cloudinary correspond to the tools `transform-asset`, `generate-archive`, `download-asset-backup` and `get-usage-details`. A further tool in the same list is `get-tx-reference`. The server that includes all five is the Cloudinary Asset Management MCP Server, which the Claude marketplace lists for managing Cloudinary images, videos and files.